`idle.StopReason.Value is not BetaManagedAgentsSessionRequiresAction` is the C# test that decides whether an idle event ends the stream loop of a Claude Managed Agents (beta) session. Any stop reason other than "requires action" finishes the loop. A terminated event finishes it with no test at all. A session error is logged and reading continues, since a session that gives up follows the error with an idle or terminated event. These cases sit inside `switch (e.Value)`:

```csharp
case BetaManagedAgentsSessionErrorEvent error:
    Console.Error.WriteLine($"Session error: {error.Error.Type.Raw()}");
    break;
case BetaManagedAgentsSessionStatusIdleEvent idle:
    done = idle.StopReason.Value is not BetaManagedAgentsSessionRequiresAction;
    break;
case BetaManagedAgentsSessionStatusTerminatedEvent:
    done = true;
    break;
```